Farah is writing a nightly job that copies an insurance brokerage's several hundred agents from AWS into an internal catalog. Her first attempt counts upward, asking for page 1, page 2 and page 3, and she has no reliable way to know when to stop.

The List Agents endpoint of Claude Managed Agents on Amazon Bedrock (beta) does not use page numbers. It paginates with an opaque cursor, a token that the client passes back unchanged without interpreting it. Each response may carry a `next_page` value that begins with `page_`. Farah sends that value as the `page` query parameter of the following request:

```
GET /anthropic/v1/agents
    response: "next_page": "page_N"
GET /anthropic/v1/agents?page=page_N
```

The loop ends when there are no more results. In that case `next_page` is either null or omitted from the response entirely, so her job has to treat both cases as the stopping signal.